A consultant restructuring a client's agent system has made three changes. The second one was rolled back, and now he is unsure what to measure the third against, and whether to renumber it.

The support-desk example plan in Anthropic's single-agent-loop-kit repository, written in an audit dated 2026-10-08, settles both points in its worklist. Every change is a numbered variant: `v1`, `v2` and so on. Each variant is compared with the last one that was kept. In the plan's words, "A reverted variant keeps its number and is skipped."

In that plan, `v1` is compared with `baseline`, the system as it started, and the later lines read "compared with `<last kept>`". Under the same rule, the consultant's rolled-back change stays `v2`, his third change is `v3`, and he compares `v3` with `v1`, provided `v1` was kept.